**Knowing why a session paused before opening it**

Amara runs a data team's migration jobs through Claude Code in the background. Her desktop alert only says that something paused, so she opens each session to learn whether it wants an approval or an answer.

The `waitingFor` field in `claude agents --json` output (part of agent view, which is in research preview) tells her directly. It appears when an entry's `status` is `waiting`, and it names what the session is blocked on:

- `permission prompt`: an approval
- `input needed`: a question from Claude or an input request from an MCP server
- `sandbox request`
- `worker request`
- `dialog open`

She puts the value into the alert text:

```bash
claude agents --json | jq '.[] | select(.status == "waiting") | {id, waitingFor}'
```

When `status` is `busy` or `idle`, the field is not there.